A substitute picks up a math plan five minutes before the bell and needs to know what is being taught, what to gather and how the period divides up.

Math plans from the `k12-lesson-plan-creation` skill, in Anthropic's k12-teacher-skills repository, put all of that in the opening section, "At a glance". The standard appears word for word in a `special` callout. This is the plan's only verbatim quote of it; everywhere else standards go by code plus a short gist. A one-line lesson arc names the phases with minutes, such as "Launch 8 → Explore 15 → Discuss 12 → Synthesize 5 → Exit 5", so that the period's shape is visible before any detail. Each material is named plainly, for example "Number cards 0-20". The SMPs (Standards for Mathematical Practice) for the lesson are named there too.